**I set Project instructions to `managed-only` in Claude Code. That guarantees no instructions from the repository ever reach Claude, right?**

Not entirely. The `managed-only` value controls what loads at launch: only your organization's managed `CLAUDE.md` and auto memory, the notes Claude writes for itself. It excludes your project, local, and user `CLAUDE.md` files, your `.claude/rules/` files, and every `AGENTS.md`.

Some repository content still comes in on demand. A subdirectory's `CLAUDE.md` and its `.claude/rules/` files can load, and so can path-scoped rules, which are rules tied to one part of the codebase. Expect those to appear as Claude works. The **Project instructions** setting is in `/config` on Claude Code v2.1.277 or later.